**Multiple repositories in a cloud session**

Claude Code cloud sessions, which run on Anthropic-managed infrastructure by default, support multiple repositories. Where you choose them in the Claude Desktop Code tab depends on the layout. On the current layout, select a cloud environment, and then pick the repositories in the row under the prompt box. On the earlier layout, the choice is above the prompt box, and you click **+** beside the selected repository to add another.